Selecting **Anthropic managed** on a workspace's Data retention page in the Claude Console has two effects worth knowing. The workspace comes off Enterprise Frontier Safeguards (EFS, in beta), and Anthropic Human Review can be turned back on. Sometimes the card can't be selected at all. In that case, change your organization's policy for new workspaces first, then return to the page to choose the card and save.